**Precompute compaction in Claude Code**

Precompute compaction lets Claude Code summarize your conversation in the background before the context fills up. Automatic compaction replaces a long conversation with a summary, and having that summary prepared ahead of time means you wait less when it runs. There is a cost: each background summary counts toward your usage. The feature can run on Pro, Max, Ultra, and Team plans in the sessions that support it, and `"precomputeCompactionEnabled": false` turns it off.